Developers working in SAPUI5 or OpenUI5 who want Claude, or a coding agent, to support their projects can find a plugin made for that job in the Claude marketplace. That plugin is named UI5, and its page is claude.com/marketplace/plugins/ui5. The listing covers both SAPUI5 and OpenUI5 under the one name, and its stated focus is UI5 development.